After switching a beekeeping advice app to send only each keeper's latest question, the developer wonders whether the local list of past messages can go. It can't. Message threads, a beta on Claude's Messages API (header `message-threads-2026-08-12`), hold a conversation on the server on a best-effort basis. A thread expires 5 minutes after its last request, and no API lists or reads one back.

When Python code sends the `thread` field itself instead of using the SDK's thread helper, the app's own transcript is the only material for a replay, meaning a resend of the full conversation in a new thread:

```python
from anthropic.types.beta import BetaMessageParam

history: list[BetaMessageParam] = []  # your copy of the whole conversation
```

A keeper who walks out to inspect a hive and returns later may find the thread gone. The code then sends `messages=history + new_messages` to `claude-opus-5-6` with `thread={"type": "create"}`.